Writing correct output files is only part of what a Python eval runner for a Claude app must do under the Claude API skill. It also resumes using filenames that include the rep number, backs off, stops any case at a wall-clock ceiling, records failures in a sidecar, and guards itself with a harness-integrity gate. On the command line it accepts `--reps`, `--model` and `--variant`. This list comes from the skill's JavaScript template, `runner-scaffold.mjs`, which such a runner stands in for when no `node` or `bun` is available.